The `404` status on organization webhooks requests (Claude API, beta, `/v1/organizations/webhooks`) covers five situations:

* The `anthropic-beta: webhooks-2026-10-07` header is absent.
* Organization webhooks haven't been turned on for the organization by Anthropic.
* HIPAA readiness is enabled for the organization.
* The credential is of a kind these requests don't accept.
* No endpoint in the organization has the given `webhook_endpoint_id`.